# Decision guide: which citation type to handle in the Anthropic C# SDK

When Claude cites supplied material, the response's `TextBlock.Citations` holds `TextCitation` values. `TextCitation` is a union, so code has to unwrap it before reading a location. The kind of material that was cited determines which type is inside.

| Cited material | Type | Location properties | Accessor |
|---|---|---|---|
| Plain text document | `CitationCharLocation` | `StartCharIndex`, `EndCharIndex` | `TryPickCitationCharLocation` |
| PDF | `CitationPageLocation` | `StartPageNumber`, `EndPageNumber` | `TryPickCitationPageLocation` |
| Custom content document | `CitationContentBlockLocation` | `StartBlockIndex`, `EndBlockIndex` | `TryPickCitationContentBlockLocation` |
| search_result block | `CitationsSearchResultLocation` | `Source` | `TryPickCitationsSearchResultLocation` |

All four types have a `CitedText` property with the quoted passage. A fifth accessor, `TryPickCitationsWebSearchResultLocation`, also exists on the union. Both search accessors are spelled with the plural `Citations`, and the character, page and content block accessors use the singular `Citation`.

There are two ways to unwrap an entry. An application that sends one kind of material can call the matching `TryPick` method. An application that mixes kinds can switch on `.Value` and give each type a case:

```csharp
switch (citation.Value)
{
    case CitationPageLocation p:
        Console.WriteLine($"{p.CitedText} (pages {p.StartPageNumber}-{p.EndPageNumber})");
        break;
    case CitationContentBlockLocation b:
        Console.WriteLine($"{b.CitedText} (blocks {b.StartBlockIndex}-{b.EndBlockIndex})");
        break;
    case CitationsSearchResultLocation s:
        Console.WriteLine($"{s.CitedText} ({s.Source})");
        break;
}
```

The last case applies when the request included a `SearchResultBlockParam` with citations enabled, and it prints the citation's `Source` next to the quoted text.